**Issue Tracker Triage: Four Tickets Against a Claude Managed Agents Integration**

These tickets concern an application that reads SSE streams from Claude Managed Agents (beta). "Previews" means the `event_start` and `event_delta` events that a connection requests with `event_deltas[]` to show text during generation.

**Ticket A: "Thread view returns 404."**
The log shows `GET /v1/sessions/{sid}/threads/{tid}/events/stream`. No such endpoint exists, since `/events/stream` is valid only at session level. Change the path to `/threads/{tid}/stream`. If the 404 persists, check both IDs and confirm that the managed-agents beta header is present. *Resolution: client bug.*

**Ticket B: "400 after adding a new preview type."**
The error names `event_deltas`. A developer added an event type hoping to preview it, but the parameter accepts `agent.message` and `agent.thinking` only. A request with over 100 values fails the same way, so also confirm that the parameter is not being appended in a loop. *Resolution: remove the value.*

**Ticket C: "Opted in, but no previews."**
The request does carry `event_deltas[]=agent.message`, which rules out a missing opt-in. The turn ran on a thread other than the one this connection reads. Call `GET /v1/sessions/{sid}/threads` to see which thread ran, then stream that thread. *Resolution: working as designed.*

**Ticket D: "First status change is missing on short tasks."**
The client posts its message and connects afterward. A fast status transition emitted before the connection opened never appears on it, because a stream replays no history and no current state. List the session's events with `GET /v1/sessions/{id}/events` to read what was missed, and open the stream before sending from now on. *Resolution: client bug.*